Two colleagues work on the same repository. Claude Code's `/security-review` command runs on Anselm's laptop, where he made an ordinary full clone, but it fails with `fatal: ambiguous argument 'origin/HEAD...'` in the CI checkout that Beatriz uses.

The command diffs the branch against `origin/HEAD`, the local ref that records the `origin` remote's default branch. Git creates that ref only when the remote advertises a default branch and the fetch refspec (the rule for which branches are fetched) covers it. A full `git clone` of a remote with commits meets both conditions. The ref is missing in these setups:

- a single-branch or CI checkout, which fetches too narrow a refspec
- a remote whose server-side HEAD points at a branch nobody pushed
- a repository with no `origin` remote, or one that was never fetched

Beatriz's checkout is the first case, so she needs to create the ref.